**Blocking Slack DMs doesn't pause the 7 days**

Days spent blocked still count against the 7 days that a Slack member without a Claude account has for organization-billed DMs with Claude. A member whose period began before an admin stopped these DMs has less time left, or none, when access returns. Members still under every limit can message Claude again and see their scheduled daily briefs resume. This holds for each Claude Tag control that stops these DMs: the restriction toggle, **Allow direct messages**, and the workspace's enable or respond switch.